When the API sends no response headers, Claude Code 2.1.261 lets the retry wait as long as `API_TIMEOUT_MS` (default 10 minutes), where it previously waited another 3 minutes. For a different problem, an organization's policy failing to load, for example because a proxy does not pass the endpoint through, the same version reports the cause. Run `/status` or `claude doctor` and read the line labeled "Organization policy".